**Untrusted folders and skill permissions in Claude Code**

Never having trusted a folder does not stop its project skills from pre-approving tools. During a `claude -p` run there, Claude Code still honors whatever tool access a checked-in skill gives itself, and that access can be broad. An individual's safeguard is to inspect each skill's `allowed-tools` frontmatter before starting Claude Code in the repository. To make Claude Code ignore that field in repository skills across a whole organization, an administrator turns to the managed setting `allowManagedPermissionRulesOnly` (v2.1.282 or later for project skills).